An engineer building litigation software worries most about a model that cites a case confidently and gets it wrong. She wants to know how others test for that and what they found.

One customer quoted on Anthropic's Claude for legal teams page described its method. It evaluates every model against 24+ legal-specific scorers, including citation accuracy, ungrounded case quotes, memory leakage and refusal correctness. Its reason: "in litigation, an authoritative-sounding hallucination is worse than no answer." The customer said Claude wins its internal bake-offs every time on the metrics that matter for legal work, particularly grounding and citation faithfulness, and that this is why the highest-stakes parts of its pipeline run on Anthropic. These results come from the customer's own internal comparisons.